The Merch Maker plugin on the Claude marketplace, which designs custom merch in the chat, lists 19 tools. One of them is `account.profile`, and the other 18 carry the prefix `shop.`:

```
account.profile
shop.browse
shop.cart
shop.choose_product
shop.collections
shop.open_link
shop.orders
shop.pick_design
shop.preview_collection
shop.products
shop.proposals
shop.propose
shop.publish_collection
shop.report_feedback
shop.round_status
shop.set_destination
shop.unpublish_collection
shop.update_cart
shop.update_collection
```

In that list, `account.profile` is the only Merch Maker tool whose name does not begin with `shop.`.